Warp's open-source repo is covered in its entirety by the company's skill-based self-improvement pattern, in which human feedback drives edits to an agent's skill file. As described on August 26, 2026, separate spec-writing, review and triage agents each carry their own loop. Warp founder Zach Lloyd described the scale: "We have hundreds of people contributing and we're doing thousands of code reviews."